A file ID's origin and prefix select the fix for a file 404 in the Claude Compliance API. Take the first step that applies:

1. An ID from a message's `generated_files` array: look up the chat it came from.
2. A `claude_proj_file_...` ID: list the project's attachments.
3. A `claude_file_...` ID: reconcile it against recent `claude_file_uploaded` or `claude_file_deleted` activities, and check for the chat's `claude_chat_deleted` activity as well.